**I'm new to managing Claude Desktop on Vertex AI. We never configured any model list. Which model does a fresh session start on, and can we stay on an older one?**

Since Claude Desktop v19.39161.7 (December 21, 2026), it starts on whatever `opus` means, which that release changed to Opus 5.6 with all providers and most gateways, apart from some Amazon Bedrock exceptions. The rule covered third-party deployments when three things were true: the new session had no saved model, `inferenceModels` was unset, and the provider gave the app no model list. Vertex AI, Bedrock Mantle, Foundry and some sign-in methods fit that last condition.

Foundry was different, because its sessions started on what `sonnet` means. With Bedrock Mantle, `opus` kept an older model while Mantle lacked the new ones. To stay on an older model, list it in `inferenceModels`.